**A long-running process with open connections**

A process that stays alive and keeps connections open needs a guard against other parties using those connections. In MCP Inspector v2, that guard is a token combined with file permissions limited to the same user. The component protected this way, which runs for a long time and holds the live connections, is called the mcpdo daemon.